**Effective-settings endpoint**

The effective-settings endpoint of the Claude Compliance API returns the settings actually in force for one organization. Its response covers three categories: data-privacy, security, and capability settings. It complements the directory endpoints, which list a Claude Enterprise organization's linked organizations, users, roles, and groups. The directory describes who and what exists, and this endpoint describes the configuration that applies to a given organization.